# `tagSession()` in the TypeScript Agent SDK

`tagSession()` attaches a tag to a session in the TypeScript Agent SDK (`@anthropic-ai/claude-agent-sdk`). Its first argument, `sessionId`, is the UUID of the session to tag. Its second argument, `tag`, is required and has the type `string | null`: a string sets the tag, while `null` clears it. An optional `SessionMutationOptions` object comes third, and the promise resolves with no value.

```typescript
function tagSession(
  sessionId: string,
  tag: string | null,
  options?: SessionMutationOptions
): Promise<void>;
```